**Briefing: skills.sh and the case for an open skills standard**

**What it is.** skills.sh is a registry of agent skills, which are packages of know-how that agents can use. It sits on top of Anthropic's open Skills spec and was built by Andrew Qu, Chief of Software at Vercel, a platform for building and deploying web applications and agents. Developers use it to discover skills, install them and bring a local copy into their own codebase.

**Qu's position.** Speaking with Anthropic, Qu said he likes that skills are open, that anyone can contribute and that the best ideas win. He contrasts this with keeping everything closed to a single-threaded roadmap, and argues that letting people submit ideas produces new and more ergonomic ways of doing things.

**His example: discovery by URL.** Roughly a month after skills.sh launched, someone at Cloudflare published a spec for URL-based discovery, which would let skills be found at something like a `/.well-known/skills` path on a domain. Qu thought it was a great idea. Because he maintains the popular installer `npx skills`, he was able to implement it right away, and he watched in parallel as it moved up the official spec progression. He credits the author's ability to share the idea for the existence of that web discovery pattern.

**Who contributes.** According to Qu, some of the most popular skills on skills.sh come from non-developers. He said skills have let non-technical people with a background in a specific field contribute to the AI ecosystem.